**Q: My team keeps mentioning "Claude Tag." Is that a separate app I have to open?**

Claude Tag is Claude added to your team's Slack workspace as a member, so the place you work with it is Slack. It shows up in the conversations where your team already talks. Once you, a teammate or an admin adds Claude to a channel, anyone there can tag it and get a reply in the thread. Because Claude is a member of the channel, it has read the channel before it answers, it can use the tools connected to that channel, and the people in the channel can see the exchange and take part in it.